Service account attachment is the whole of the Google-side work for Claude API Workload Identity Federation, because Google automatically issues identity tokens to any workload that has an account attached. The method varies a little by platform. Cloud Run, Cloud Functions, App Engine and Compute Engine (GCE) attach a dedicated account directly to the service or instance, as in this Cloud Run deployment:

```bash
gcloud run deploy my-service \
  --service-account inference-worker@my-project.iam.gserviceaccount.com
```

Google Kubernetes Engine (GKE) relies on Workload Identity and the `iam.gke.io/gcp-service-account` annotation instead.